**How to pick classic OAuth scopes for a Zoom IQ team and deal dashboard**

These steps follow the scope-to-API lists in `classic-scopes.md`, a reference in the Zoom plugin for Claude. An OAuth scope is a named permission associated with particular APIs.

1. **Decide how much team detail the dashboard shows.** `iq_team:read` ("Get team info in User level") has one API, List Account Teams, plus the deprecated version of it. Showing members, managers or a team's details points to `iq_team:read:admin` ("Get team info"), which also covers List Team Members, List Team Managers, Get Team Detail and List Unassigned Team Users.

2. **Check whether the dashboard edits teams.** `iq_team:write:admin` ("team resource read&edit") covers Create Team, Delete Team, Update Team name and Move team to new parent. It also covers assigning and unassigning both team members and team managers, and granting or removing additional access for the current team or for target teams.

3. **Add a deal scope for viewing deals.** Either `iq_deal:read` or `iq_deal:read:admin` covers List deals, Get deal information and Get deal activities, with deprecated versions of all three. The two share the description "Retrieve ZoomIQ Deal information with activity".

4. **Note which version of each API the code calls.** Many Zoom IQ APIs are listed under a scope once as the current version and again with the marker [Deprecated]. List deals is one such API, and List Account Teams is another.

A view-only dashboard with full team detail could end up with `iq_team:read:admin` and `iq_deal:read:admin`.